**Dashboards from Claude for PMs: built on what, showing what?**

They are built on the firm's connected data. Anthropic's guide "The AI Investment Firm" counts creating dashboards on demand among its main use cases for portfolio management and deals: a portfolio manager asks Claude for an interactive dashboard, and Claude builds it from that data. The guide offers two examples of what such a dashboard might show. One is cross-asset moves around an event, and the other is a roll-up of metrics from portfolio companies.